**I sent only `hosts` when creating an allow rule on a Claude Tag Bundle. Why does the result contain ports and methods I never set?**

The Claude Tag API (beta, Claude Enterprise organizations only) returns the new domain entry with its defaults filled in. For an allow entry given only hosts, that means port 443, three methods, and null `path_patterns` and `condition`:

```json
{
  "type": "bundle_domain",
  "id": "apr_01Tk7mWb4XcQ9dF2yLs8Vn3e",
  "bundle_id": "capp_011CZkZjLP1cWxj5EtMmdgbq",
  "match": {
    "hosts": ["status.example.com"],
    "ports": [443],
    "methods": ["GET", "HEAD", "OPTIONS"],
    "path_patterns": null,
    "condition": null
  },
  "action": { "type": "allow" },
  "read_only": false,
  "created_at": "2026-12-16T10:12:45Z",
  "updated_at": "2026-12-16T10:12:45Z"
}
```

The `id` with the `apr_` prefix identifies the entry itself, and `bundle_id` names the Bundle that holds it. Keep the `id` if you plan to read that entry again later.